**Briefing: MCP Memory by Mnemoverse**

*What it is.* MCP Memory is a plugin that appears in the Claude marketplace on claude.com, where its page offers an "Add to Claude" link. The developer is Mnemoverse, whose contact address is given as hello@mnemoverse.com.

*Developer tier.* The plugin carries the Verified tier. In the Claude marketplace, Verified plugins come from developers whose identity Anthropic has verified, so the label on MCP Memory is a statement about the identity of Mnemoverse.

*What Mnemoverse says it does.* The developer's description reads in full: "Hosted persistent memory for AI agents that learns which facts help and lets the rest fade — one key across Claude Code, Cursor, VS Code & ChatGPT, no infra to run".

That sentence holds several separate claims, all of them Mnemoverse's own:

- The memory is hosted and persistent, and it is meant for AI agents.
- It is selective. It learns which facts are helpful, and the others are allowed to fade.
- A single key covers four products: Claude Code, Cursor, VS Code and ChatGPT.
- The user has no infrastructure to run ("infra" is short for infrastructure).

*How to read the listing.* The Verified label and the product description come from different parties. Anthropic verified who the developer is. The statements about learning, fading, the shared key and the absence of infrastructure are how Mnemoverse presents MCP Memory.